**`Agent` in `permissions.deny` for Claude Code**

The tool name `Agent`, added to the `permissions.deny` array in Claude Code, stops Claude from using the Agent tool to start subagents. The block covers both the built-in subagents and your custom subagents. A subagent is a specialized AI assistant that handles a delegated task in its own context window. To stop Claude from starting just one specific built-in subagent with the Agent tool, add a deny rule for that subagent instead.